**Annotated log: three Claude Tag API failures from one afternoon**

The entries below come from a job that edits a Bundle's credentials and its domain entries, which allow or block hosts. The Claude Tag API is in beta under `experimental-claude-tag-2026-10-21` and serves Claude Enterprise organizations only.

**Entry 1, adding a credential, status `503`**

```text
create_outcome_unknown
the credential may or may not have been stored; send the request again, which adds no duplicate
```

The API couldn't confirm the add. Sending the same request again is safe, because the retry creates no second credential.

**Entry 2, adding a credential, status `400`**

```text
credential_host_restricted
allowed_hosts: a network rule of the organization blocks requests to a host, or holds them for approval
```

"Network rule" is this message's name for a domain entry. Other messages call a Bundle's domain entry a "Bundle Domain". Here a domain entry blocks one of the credential's hosts.

**Entry 3, allowing a host in a domain entry, status `400`**

```text
credential_host_restricted
match.hosts: a network rule of the organization that this API cannot change blocks requests to a host
```

The code matches entry 2, yet no credential was involved, since domain entry requests can return it as well. The organization blocks the host with an entry beyond the API's reach, such as a read-only entry or one in a Bundle that the API can't change. The options are to drop the host from the request or to change the block entry in claude.ai. When claude.ai doesn't list the block entry, the Anthropic account team is the place to ask.